Customer-managed encryption keys and customer-owned storage buckets both need Anthropic's approval for the organization, project or user profile that a Claude Messages API request applies to. Approval may not have been given, or it may have been paused or withdrawn. In any of those states `POST /v1/messages` answers with a 400, and a caller who did not expect it should get in touch with Anthropic. The code is `storage_not_approved` for the bucket and `cmek_not_approved` for the keys.